**Q: I'm new to product analytics and don't know our event names. Can I still get funnels and breakdowns out of Fullstory through Claude?**

You can describe what you want in plain language. The Fullstory connector on the Claude marketplace lets you build segments, metrics and funnels in your own words, and Claude discovers your pages, elements and events so that your questions map to your product. Claude can then compute results on demand: counts, rates, trends, funnels, journeys, dashboards and friction breakdowns. The listing says these can be broken out by device, browser, geography or user property.